A head of IT keeps a rule that beta features stay out of the company rollout. Months ago he shelved the idea of having skills scanned in Claude Desktop for that reason, and he is now reviewing his list of postponed items.

Skill scanning can come off the list. In third-party (3P) deployments, Claude Desktop v18.19841.1 (2026-12-01) removed the Beta label from `skillScanningEnabled` and made skill scanning generally available.

Updating the app doesn't start any scanning by itself. Skill scanning stays off until an administrator turns it on, so he needs to turn on `skillScanningEnabled` for his deployment if he wants it.